**Q: I'm new to AWS and got asked to connect it to Claude Tag. I chose AWS SigV4 on the custom connector form. What goes in each box, and do I need a session token?**

You need a session token only if your credentials are temporary ones issued by AWS STS; otherwise leave that optional field empty. The fields are:

| Field | What to enter |
| :- | :- |
| Access key ID | The access key of the IAM user or role, for example `AKIAIOSFODNN7EXAMPLE` |
| Secret access key | The secret that matches that access key |
| Session token | Optional, for temporary STS credentials |
| Allowed websites | The AWS service endpoint host, such as `s3.us-east-1.amazonaws.com` or `lambda.us-east-1.amazonaws.com` |

Claude Tag sends the credential only to hosts listed in **Allowed websites**.